**Reply to a developer who asked to cap a session that already exists**

Hello,

You wrote that your Claude Managed Agents session (the product is in beta, header `managed-agents-2026-04-01`) was created yesterday with only an agent and an environment, and that you now want to limit what it spends. That session can't receive a limit. The `budget` object, a hard ceiling on the session's cost at public list rates, is attached only in the create request.

The rule runs in one direction. A session that started with a budget can have it changed later, or removed altogether. A session that started without one has no way to gain one. To get a cap, create a new session and include the budget from the start. In the Python SDK, a $1.25 ceiling looks like this:

```python
session = client.beta.sessions.create(
    agent=agent.id,
    environment_id=environment.id,
    budget={
        "type": "limit",
        "max_list_cost": {"amount": "125", "currency": "USD"},
    },
)
print(session.id, session.budget.max_list_cost.amount)  # sesn_01... 125
```

The `type` is `limit` for every budget. The `amount` counts US cents, which is why $1.25 appears as `"125"`. The last line confirms that the cap was attached: it prints the new session's ID, beginning `sesn_01...`, followed by `125`, again in cents.

While you are rewriting the create call, two other options go in the same request. Setting `async_tools` turns on async tools, which let the agent keep working while tool calls run, and `vault_ids` supplies stored OAuth credentials for MCP tools that require authentication. Add them only if your agent needs them.

If you run on Amazon Bedrock, expect to adapt this sample.

Regards,
Developer support